**Reading the text below the frontmatter**

Prompts, task descriptions and notes in a `.claude/plugin-name.local.md` file sit in the markdown body, which begins after the second `---` marker. A Claude Code hook that wants this text, without the YAML settings above it, can count the marker lines and keep what follows the second one. In the plugin-dev toolkit of anthropics/claude-plugins-official, the plugin-settings skill gives an `awk` one-liner for this job, reading the file named by `$FILE` into the variable `BODY`:

```bash
BODY=$(awk '/^---$/{i++; next} i>=2' "$FILE")
```